The IT helper bot that Gareth is writing for a hotel group must be able to post in Zoom chat at night, when no one is around to log in. He needs a token without a person involved.

The Zoom Chatbot API's client_credentials flow provides one, as the Zoom Plugin's API Selection Guide shows. The app POSTs to `https://zoom.us/oauth/token` with an `Authorization: Basic` header holding base64-encoded `CLIENT_ID:CLIENT_SECRET` and the body `grant_type=client_credentials`. It then uses the returned `access_token` as a Bearer token:

```javascript
const credentials = Buffer.from(`${CLIENT_ID}:${CLIENT_SECRET}`).toString('base64');
const response = await fetch('https://zoom.us/oauth/token', {
  method: 'POST',
  headers: { 'Authorization': `Basic ${credentials}` },
  body: 'grant_type=client_credentials'
});

const { access_token } = await response.json();

fetch('https://api.zoom.us/v2/im/chat/messages', {
  headers: { 'Authorization': `Bearer ${access_token}` }
});
```

This token is limited to bot actions.